You plan to select your own key under **Encryption key** while turning on Enterprise Frontier Safeguards for a workspace on Claude Platform on AWS, where the feature is in beta. The storage, workspace and STS permissions you gathered for setup do not finish the list. Attaching a customer-managed key, a step that cannot be undone, adds one more requirement for the IAM principal: the KMS permissions for that key.